**`claude update` for a recurring supervisor stall**

`claude update` is the next step when restarting the Claude Code supervisor, the process that runs background sessions for agent view (research preview), doesn't clear the error that the background service did not respond. It applies on macOS or Linux with Claude Code older than v2.1.300, when the stop command printed `stopped` and the same error returned anyway. Update, then repeat both commands:

```bash
claude update
claude daemon stop --any --keep-workers
claude agents
```